All the cloud team handed over was one line, the ARN of a key in AWS KMS. The developer of an aquarium-care assistant now has to make the company's Anthropic organization aware of that key from a Python script.

The Admin API supports customer-managed encryption keys (CMEK), and registering one creates an external key. Three arguments go in: a readable name, a geo, and a provider configuration holding the ARN.

```python
key = client.beta.organization.external_keys.create(
    display_name="prod-key", geo="us",
    provider_config={"type": "aws", "kms_arn": "arn:aws:kms:..."},
)
```

Inside `provider_config`, `"type": "aws"` names the provider and `kms_arn` carries the full ARN. Registering alone does not attach the key to a workspace; `external_keys.validate(key.id)` and then `workspaces.update("wrkspc_...", external_key_id=key.id)` follow. On Claude Platform on AWS the client differs and there is no validate step.